The "Reading an answer" section of `ask-caisey.md`, in Anthropic's Claude for Financial Advisors plugin, sets the citation form that Claude uses for the onboarding example from CAISey, CAIS's assistant. The onboarding rules tell Claude to keep the answer's bracketed numbers and, under the answer, to give each number's citation once, taken from that answer's own `citations` list:

```
[1] [CAIS citation <citation_id>: <file_name>, page <pages>]
```